A site reliability engineer browsing Anthropic's `anthropics/oncall-kit` repository on GitHub comes across what looks like a chat log of a CI outage and wonders whether she is reading about a real failure. She is not. The file `test-fixtures/corpus/threads/INC-2026.md` is a test fixture, meaning made-up sample data, and its heading says so:

```
# INC-2026 — 2026-06-12 (FICTIONAL — test fixture)
```

The invented thread covers one incident from start to finish. At 22:45, alerts-bot reports `runner-capacity` firing. Priya Shah takes the alert and looks at `runner.available` by pool, the autoscaler logs and the read-only command `kubectl get nodes | grep NotReady`. She then checks node image and driver versions against last known good. The root cause is "autoscaler stuck again (cloud API errors)", and the fix is "restart; added retry". At +24m, metrics are back to baseline and she resolves the incident.